The token count reported for a background subagent in the Python Agent SDK describes one API request rather than every request the subagent made. During the run, progress updates (`TaskProgressMessage`) give the figure for the latest request. When the run ends, the notification (`TaskNotificationMessage`) gives the figure for the final request. In both messages the number is `total_tokens` inside the `usage` field, a `TaskUsage` dict that also holds tool calls in `tool_uses` and elapsed time in `duration_ms`.

```python
if isinstance(message, TaskProgressMessage):
    latest_request_tokens = message.usage["total_tokens"]
```